Monday's deploy of a bike-shop repair assistant rewords two tool descriptions and retires a tool that turned out to be unsafe. Chats opened last week are still active on the Claude API with Claude Haiku 5.5, a model with preserved thinking, where a changed `system` or `tools` invalidates existing thinking and can bring a 400 error.

A release counts as a change to those running chats, and even the fix that makes code append-only can be one. Each running chat should keep getting the `system` and `tools` of its last successful request, since its newest thinking came after that version; an older version would invalidate it. The rewording goes only to new conversations.

Safety changes do reach running chats: append a system message with a `tool_removal` block (with the beta header for the case) for the tool, or a system message for a changed instruction.